A logistics coordinator named Tobias used his own Claude account for recipes, trip ideas and a few abandoned experiments. His company now has a Claude Enterprise plan on the same email address, and he wants the old account gone without any of its clutter turning up at work.

The fitting choice in Claude's voluntary migration, which Team and Enterprise plans support, is "Start fresh." It appears after he selects "Use your organization only." With Start fresh, nothing at all moves into the organization. The personal account closes, its data will be deleted per Anthropic's data retention practices, and the action can't be undone.

Tobias would still like his recipes. A copy of the data can usually be downloaded on the next step, though that copy leaves out the original files he uploaded. He keeps his own copies of those files separately.